# Questions and answers on Semgrep and Claude

**Do people agree with the findings Semgrep dismisses?**
Anthropic's case study of the cybersecurity company Semgrep reports that, with Claude, it confidently labeled 20% of security findings as safe to ignore. Users agreed with those labels at a rate of 92% and security researchers at 96%. The company processed and analyzed thousands of findings for customers daily.

**Did more "thinking" improve Claude's security judgments?**
Semgrep's tests found the opposite. Staff Engineer Bence Nagy said: "We found that giving Claude more tokens for 'thinking' actually made it overly cautious about security issues, becoming too conservative in its assessments." Semgrep applies such findings when fine-tuning Claude's parameters for security work. Nagy named no version in this remark; Claude 3.7 Sonnet is the only Claude version the case study mentions.

**How does Semgrep access Claude?**
It goes through Amazon Bedrock, which allows Claude to be used within private environments such as an organization's Amazon Virtual Private Cloud (VPC). This suits Semgrep because its customers are frequently in industries with strict data governance requirements. Co-founder Drew Dennison called security and privacy "non-negotiable" and said the Bedrock setup offers flexibility without compromising performance.

**What does Semgrep expect next?**
Dennison predicted that as software development becomes more accessible, less experienced engineers will generate more AI-written code. His answer to keeping that code secure had two parts: security tools embedded directly in the AI's generation process, and verification systems that audit code in the chain of thought.